**Q: Candidate backed out before their start date. What does the full invite flow look like in the Admin API, including taking one back?**

Everything sits under `/v1/organizations/invites`:

```
POST   /v1/organizations/invites               invite a person
GET    /v1/organizations/invites               list invites
GET    /v1/organizations/invites/{invite_id}   check one invite
DELETE /v1/organizations/invites/{invite_id}   withdraw it
```

The two `GET` calls are how you track an invitation's status. For your candidate, find the invite and send the `DELETE`. Withdrawal applies before acceptance. A person who already accepted has become a member, and members are removed with `DELETE /v1/organizations/users/{user_id}`.

In a Claude Enterprise organization, use an Enterprise Admin API key with `read:members` for the reads and `write:members` for creating and withdrawing. Claude Console organizations have the same invite endpoints.